A sample `instructions` prompt for threshold compaction (beta, Claude Messages API) in requests that define `tools` reads:

```text
Summarize the transcript inside <summary></summary> tags. Include relevant information in the summary for continuing the task in the next context window. Do not call any tools while writing this summary; respond with text only.
```

Its final sentence is what guards against the model calling a tool mid-summary, which would return a `compaction` block with `content: null`. The setting is not accepted on message threads.